An airport lounge app runs quick menu translations and one slow weekly newsletter through Claude. Its developer copied the client setup into two files to give them different patience levels, and the copies keep drifting apart.

One client is enough with the Anthropic TypeScript SDK. The constructor sets client-wide defaults for `maxRetries` and for `timeout`, which is in milliseconds per attempt. The second argument of a call overrides them for that call alone:

```typescript
const client = new Anthropic({ maxRetries: 0, timeout: 60 * 1000 });

await client.messages.create(
  {
    max_tokens: 1024,
    messages: [{ role: "user", content: "Draft the lounge newsletter" }],
    model: "claude-opus-5-6"
  },
  { maxRetries: 5, timeout: 120 * 1000 }
);
```

Translations get no retries and one minute, while the newsletter gets five retries and two minutes per attempt. Setting `timeout` has a side effect: it turns off the SDK's check for long requests, which otherwise refuses non-streaming Messages requests with `max_tokens` above 21,333.